# Units, enumerations and nulls in Compliance API settings

A client that formats the effective organization settings response (GET `/v1/compliance/organizations/{organization_id}/settings`) has to know what each number measures and what each null means. The table covers three settings: `inference_hooks_configuration`, which describes how the organization's endpoint inspects prompts and returns verdicts; `default_model`; and `model_access`.

| Setting | Field | How to read it |
|---|---|---|
| `inference_hooks_configuration` | `prompt_verdict_timeout_ms` | Longest wait for a prompt's verdict, in milliseconds |
| `inference_hooks_configuration` | `rollout_percentage` | Percentage of requests inspected, 0 to 100 |
| `default_model` | `api_name` | Default model; null means the model Anthropic recommends is used |
| `default_model` | `effort_level` | Effort level; null means the model's own default applies |
| `model_access` | `api_name` | The model that the entry describes |
| `model_access` | `enabled` | Whether the model is turned on for the organization |
| `model_access` | `max_effort_level` | Organization-wide effort limit; null means none is set |

A timeout of 2000 would be two seconds, and a rollout of 25 would be a quarter of requests. The rollout is a percentage and not a fraction, so 1 means one percent.

The two effort fields accept the same five values: `low`, `medium`, `high`, `xhigh` and `max`. Their roles differ, since `effort_level` is a starting level and `max_effort_level` is a ceiling, and their nulls need separate labels.

```python
def effort_label(default_model_value):
    return default_model_value["effort_level"] or "model's own default"

def limit_label(model_access_entry):
    return model_access_entry["max_effort_level"] or "no limit set"
```

The `model_access` array covers each model that is publicly available without separate approval.